**My instinct was to call `CopyToAsync` right on the result of `client.Files.Download`. Is that how saving works in Anthropic's C# library?**

One step comes first. The Anthropic C# SDK returns a binary download as an `HttpResponse`, and `CopyToAsync` is a method of .NET's `Stream`. Get the content as a stream with `await response.ReadAsStream()`, then copy that stream into the target:

```csharp
using System.IO;
using Anthropic;
using Anthropic.Models.Files;

AnthropicClient client = new();

FileDownloadParams parameters = new() { FileID = "file_011CNha8iCJcU1wXNR6q4V8w" };
var path = "/home/user/documents/report.pdf";

using var response = await client.Files.Download(parameters);
using var contentStream = await response.ReadAsStream();
using var fileStream = File.Open(path, FileMode.Create);
await contentStream.CopyToAsync(fileStream);
```

The target in this example is a file on disk, opened with `File.Open(path, FileMode.Create)` from `System.IO`. Any other .NET `Stream` can take the place of `fileStream`.